A contractor inherits an older integration for a fitness coaching app. It edits customer names in the Claude API, and every request still carries a beta header dated March 2026. His task is to start sending each customer's account status too.

Account status belongs in `external_user_details`, a body parameter of the Claude API's Update User Profile endpoint, `POST /v1/user_profiles/{user_profile_id}`. It holds details about the entity that a profile represents, as the platform states them. The endpoint does not accept this parameter under two legacy beta headers: `user-profiles-2026-03-24` and `user-profiles-2026-08-18`. Moving from the first to the second would therefore not help. This request uses neither:

```bash
curl https://api.anthropic.com/v1/user_profiles/$USER_PROFILE_ID \
    -H 'Content-Type: application/json' \
    -H 'anthropic-version: 2026-10-21' \
    -H "Authorization: Bearer $ANTHROPIC_API_KEY" \
    -d '{"external_user_details": {"account_status": "suspended"}}'
```

Once set, such a value can be replaced but not cleared.